`file_id` is an optional field on `ccr_session_file_added`, the Compliance API activity (`GET /v1/compliance/activities`) for a file that a user added to a Claude Code session. It identifies the Files API file that was added, for example "file_01HX...". The `platform_file_uploaded` activity for that file carries the same ID. When the file was not uploaded through the Files API, `file_id` is omitted.